**Glossary: terms used when rolling back self-hosted Claude Managed Agents**

**Redeploy.** A rollback method that starts the old release against the database that the upgrade migrated. It keeps every record, but it works only if the old release accepts that database.

**Restore.** A rollback method that replaces the database with a backup and loses everything written since the backup started.

**Idle cleanup.** The process that deletes a session's `/workspace` files after the session has been idle for a set time. On 0.17.x or earlier, and after any restore, it can delete files that are still wanted. Operators disable it for every rollback, including a planned redeploy, since a redeploy can end in a restore. They edit the files of both releases, so cleanup stays off whichever one starts.

**Idle limit.** The setting that controls idle cleanup. Kubernetes uses `dispatcher.retentionDays` in the sandbox values files, and Docker Compose uses `CMA_SANDBOX_WORKSPACE_KEEP` in `.env`. Record the new release's value first. Then set `0` in each old and new values file that sets it, or in both `.env` files.

**Migration log.** On Kubernetes, the output of `kubectl -n cma-server logs job/$server-migrate`, where `$server` holds the server Deployment's name. The log belongs to the rollback when the number after `binary:` is the old release's. If the new release's number appears, run the command again. The log of a failed migration disappears, and an operator who misses it repeats the server chart's `helm upgrade`.

**`cannot downgrade`.** The log message that ends a redeploy and sends the operator to a restore. On Kubernetes it appears in the migration log, and the operator waits for Helm to fail before continuing. On Docker Compose it appears in `docker compose logs` after the old stack fails to start.